# Questions and Answers: Everyday Work with the Anthropic `ant` CLI

**I edited an agent's prompt in my repository. Must I list its file again?**

Not if the file has been applied before. `ant apply`, which syncs Claude Managed Agents resource files and needs `ant` 2.18.0 or later, keeps each resource's ID in `claude-lock.json`. Run with no arguments, it reconciles everything tracked there:

```sh
ant apply
```

**Where does that prompt live?**

It is the Markdown body of the agent file, for example `agents/summarizer.md`. The YAML frontmatter above it is the agent config: `name`, `model` and `tools`. A summarizer that stays off the web can use `type: agent_toolset_20260401` with `default_config: {permission_policy: {type: auto}}`, and set `web_fetch` and `web_search` to `enabled: false` under `configs`.

**What if I create the agent directly, without `ant apply`?**

Load the prompt with an `@file` reference, which is a quoted string starting with `@` that `ant` expands into the named file's contents. It works in stdin bodies and structured flag values. For `ant beta:agents create`, put `system: "@./prompt.txt"` in the stdin body.

**How can a script capture just the reply text from `ant messages create`?**

Filter on block type with a GJSON path in `--transform`, and add `-r` to print the string unquoted:

```sh
ant messages create --model claude-opus-5-6 --max-tokens 1024 \
  --message '{role: user, content: [{type: text, text: "Write a release note headline."}]}' \
  --transform 'content.#(type=="text").text' -r
```

A thinking block can occupy the first position in `content`, which is why the path asks for the block whose type is `text`.